# Telemetry in Claude Code self-hosted environments

A self-hosted environment runs Claude Code cloud sessions on hosts that you operate. The feature is in public beta on Team and Enterprise plans. The process that executes the sessions is the runner, and the session processes it starts are called session children.

Session children report operational telemetry to Anthropic by default, and they continue to do so until the operator turns it off. The place to set telemetry variables is the runner process. The server also supplies environment variables for sessions, which raises the question of whose value wins. The runner applies the server-provided variables first and then re-asserts the operator's telemetry variables, so the value set on the runner takes precedence over the server's.

Most of the controls are the ones Claude Code uses generally. These four apply to session children:

- `DISABLE_TELEMETRY`
- `DO_NOT_TRACK`
- `DISABLE_ERROR_REPORTING`
- `CLAUDE_CODE_DISABLE_NONESSENTIAL_TRAFFIC`

Only one control is particular to self-hosted environments, and it works in the opposite direction from those four. Datadog operational metrics are off by default in a self-hosted environment, and setting `CLAUDE_CODE_BYOC_ENABLE_DATADOG=1` on the runner opts in to them.

A related variable, `CLAUDE_CODE_DISABLE_FEATURE_FLAGS`, does a different job. With `CLAUDE_CODE_DISABLE_FEATURE_FLAGS=1`, Claude Code stops fetching feature flags, while telemetry keeps flowing unless `DISABLE_TELEMETRY` is set as well. The feature-flag variable needs Claude Code v2.1.319 or later.